**Q: I assumed I could filter the Usage and Cost Analytics API down to customer-paid requests. What's the payer parameter called?**

There isn't one. The Usage and Cost Analytics API offers neither a filter nor a field that names who paid, so a Claude Platform OAuth Linked billing (beta) app has to infer it from the cost endpoint.

Compare two fields on each row. `amount` is your cost, and it's 0 for a request the linked customer pays for. `list_amount` is the list price whichever side pays. When a row has `amount` equal to 0 and `list_amount` greater than 0, the customer usually covered everything in that row. The pattern holds usually and not always, so present it as an inference in your reports.